An `action` of `changed` on an `org_security_control_attestation_updated` activity normally means that a Security posture attestation was saved again with another value. The Activity Feed of Anthropic's Compliance API has one dated exception. When the activity's `created_at` is on or before October 23, 2026 (UTC), `changed` can also record a save with the same value. Such an activity is recognizable because its `status` equals its `previous_status`.